What an authorization server advertises affects how an MCP client identifies itself. Without pre-registered credentials, which take precedence, the client looks for `client_id_metadata_document_supported` and uses a Client ID Metadata Document (CIMD) when that is advertised. Failing this, the presence of a `registration_endpoint` leads it to Dynamic Client Registration (DCR), and with neither available it prompts the user. Anthropic's mcp-server-dev plugin documents this sequence, pre-registered → CIMD → DCR → prompt user, as the client priority order.